The example prompt evaluation in the Claude Academy course "Claude with Google Cloud's Vertex AI" targets a prompt that assists users with AWS use cases. That prompt has to produce three types of output: Python code, JSON configuration files and regular expressions. Its key requirement concerns the form of the answer. When a user asks for help with a task, the result should be clean output in one of those three formats, with no extra explanations, headers or footers.